`/claude-api migrate`, run from the `claude-api` Agent Skill, drops beta headers once the target Claude model doesn't require them. Examples are `effort-2025-11-24`, `fine-grained-tool-streaming-2025-05-14` and `interleaved-thinking-2025-05-14`. It also switches calls from the beta client back to the standard client:

```text
client.beta.messages.create()      → client.messages.create()
Go:   client.Beta.Messages.New()        → client.Messages.New()
Java: client.beta().messages().create() → client.messages().create()
C#:   client.Beta.Messages.Create()     → client.Messages.Create()
PHP:  $client->beta->messages->create() → $client->messages->create()
```